**Q: Most examples in my classification eval share one label. Couldn't something that always predicts that label look pretty good?**

Yes, and that is the risk behind the "class balance" check in the eval-audit-and-sweep audit checklist from Anthropic's "Picking the Right Model" workshop. For classification-style evals, it has Claude examine the distribution of expected labels, because a heavily skewed set lets a constant-prediction baseline, one that gives the same answer every time, look deceptively strong. The recommended step is to report the majority-class baseline, the score from always predicting the most common label, alongside the model scores.